**I was browsing the anthropics/anthropic-sdk-typescript repo on GitHub and found a folder called `src/internal/qs`. Is that just a copy of the `qs` library, and can I import it in my own code?**

Not quite a direct copy. The `src/internal/qs` directory holds a vendored version of neoqs (PuruVJ/neoqs on GitHub), meaning that neoqs's code is included in the repository itself. Neoqs is a TypeScript rewrite of qs (ljharb/qs), a query string library, so the folder descends from qs by way of neoqs.

As for importing it, the folder sits under `src/internal`, and the modules there are not part of the package's public API. They will change between releases, so code that depends on `src/internal/qs` relies on something outside the public API.